Why can't Claude fetch a missing library in the middle of running code through the Claude API? The environment it works in is cut off from the internet, so a runtime package download isn't possible and only the libraries installed in advance can be used. That environment is the code execution tool's container, a secure sandbox that hosts all of the tool's operations, shell commands and file edits alike.